**Is split metadata invisible to everyone except Claude?**

*My understanding is that split metadata only affects Claude's view of our OAuth setup over the MCP tunnel, and internal tools carry on as before. True?*

That's mistaken. Split metadata, one of two methods for OAuth through a Claude Enterprise MCP tunnel, means editing two published documents, the authorization server's metadata and the MCP server's, after the authorization server has a tunnel route. The edits steer Claude through the tunnel, but any client that reads those documents receives the tunnel hostnames too.

A tunnel hostname accepts connections only from Claude, so clients on your own network lose the ability to sign in. Claude Code on a member's computer is one example. If you have clients like that, choose Tunnel OAuth configuration, a connector setting that leaves both documents untouched.